An owner who has connected no business tools can still get a full growth report by handing over files: a CRM deal export, a sales report, or a CSV of ads performance, for example. Claude is instructed to ask for such exports in plain terms, without stalling, and to assemble from them the same pulse it would build from live connectors. This file-based path is a supported part of the growth-pulse skill in Anthropic's Small Business plugin.